**Q: How does Anthropic's directory know where to look for new versions of my plugin? And if I give it a tag, will it jump to newer commits by itself?**

The optional **Branch or tag** field on the **Source** step of the submission controls this. Whatever you enter becomes what the developer portal calls the tracked branch or tag, which the directory follows for new versions of the plugin. If you leave the field empty, the directory follows the repository's default branch.

A tag won't advance on its own. It stays on its commit until you change the tag, so pushing new commits to a branch doesn't move what a tracked tag points at.